**Q: Anyone have a prompt that works for data room review in Claude Cowork?**

With your data room connected, use this one:

```
Read every document in the connected data room. Categorize each by type, then for the material contracts extract counterparty, term, change-of-control, assignment, and consent provisions. Flag the material issues and draft the diligence summary with a citation back to the source document and section for every entry.
```

Claude reads the whole room and sorts each document by type first. For the material contracts only, it then pulls five items: counterparty, term, change-of-control, assignment, and consent. The last steps are flagging the material issues and drafting the summary, where each entry cites both the document and the section it came from.